A music teacher has a finished concert program that he produced with AI, along with a page of notes from the work. He wants to learn something from the experience and is unsure what to look for.

Part III, the debrief, of the "End-to-end 4D workflow" exercise in AI Fluency for K-12 Educators on Claude Academy is meant for this point, with a completed output in hand. In his own notes he reflects on how each competency played out, namely Delegation, Description, Discernment, and Diligence, and where he looped back or changed course. He then reviews the questions he answered while working with AI in Part II, such as what he kept, changed, or threw out. He identifies which one he wrote the most about and which felt hardest, and considers what that shows about his strongest instincts and his room to grow.